**`hasTrustDialogAccepted` in `~/.claude.json`**

The `hasTrustDialogAccepted` entry gives Claude Code users a second way to fix an agent team teammate that was resumed without its subagent definition because the definition's folder isn't trusted. Open `~/.claude.json` and set the entry to `true` under the `projects["<path>"]` key for that folder. Use the exact key that the debug log prints. This replaces running `claude` in the folder and accepting the trust dialog. The edit is for the user to make: the notice tells Claude not to change trust settings on the user's behalf.